Clarity and responsiveness are how small-business owners win work, and padding a proposal weakens both, according to Anthropic's Small Business plugin. Their customers are people who read on a phone between jobs, which is the case for plain wording. Mission statements, stock handshake photos and a "why choose us" section are therefore left out. The plugin sets these tone rules in its proposal-builder skill.